`files->download()`, under `$client->beta` in the Claude PHP SDK, expects a positional file ID with no argument name. For Claude Managed Agents, that ID comes from a listing of a session's files, where `$files->data[0]->id` identifies the first one. What the beta method returns can be handed directly to PHP's `file_put_contents()` as the data to write.

```php
$files = $client->beta->files->list(
    scopeID: 'sesn_abc123',
    betas: ['managed-agents-2026-04-01'],
);
$content = $client->beta->files->download($files->data[0]->id);
file_put_contents('output.txt', $content);
```